**One company, two Claude organizations: does common ownership help?**

*Same legal entity owns both. I figured a Managed Agents sandbox on `limited` networking would treat keys from either as ours.*

Ownership by the same company makes no difference. For the limited-sandbox Claude API restrictions in Managed Agents (beta), any Claude organization other than the one running the session is "another organization," and that includes a second one your company owns. Reading a session with its key from sandbox code fails, for example.

What changes the classification is trust. API keys and access tokens from your trusted organizations don't count as another organization's credentials. One exception remains: when the call triggers a Claude Code routine, a trusted organization's key or token does count as another organization's.